**Expired, revoked, malformed or under-scoped Zoom tokens**

An access token that has expired, been revoked, is malformed or lacks the scopes a call requires leads to one MCP protocol error on the Zoom MCP Server. The partner-built Zoom plugin's error reference says to refresh the token and check the MCP-specific scopes in that case. The error to look for is code `-32001` with the text `Invalid access token`; the same code with `Access token is required` instead points to a missing Authorization header.